**Where do I see a Linked billing app's status, and what do the labels mean?**

Open the OAuth apps page in the Claude Console. It displays one of four statuses for each Linked billing app (Linked billing is part of Claude Platform OAuth, in beta):

| Status | Meaning |
| --- | --- |
| **Testing** | The app hasn't been published by you yet |
| **In review** | Anthropic is looking at the app, or at a change to it |
| **Not approved** | Anthropic finished reviewing the app or the change and did not approve it |
| **Active** | The app is live, and any eligible customer can link to it |

Two of the labels, **In review** and **Not approved**, can refer either to the app itself or to a change to it.